**Shuffled PD-1 and barstar in binder-gauntlet**

Shuffled PD-1 and barstar are two negative controls in the PD-L1 reference panel of binder-gauntlet, a skill in anthropics/life-sciences for designing miniprotein binders. Shuffled PD-1 fills the "no fold" role: it keeps the same composition as PD-1 and is made in-session from the PD-1 chain of PDB 4ZQK. Barstar fills the "folded, unrelated" role and is cut from a barstar chain of PDB 1BRS.